**Timeout for a custom tool that I answer by hand?**

*Claude Managed Agents, async tools, no SDK helper.*

A custom tool call that your code answers without `EnvironmentWorker` or the session tool runner has no time limit of its own. Other calls keep their time limits under async tools (beta, header `managed-agents-2026-04-01`):

| Call | Time limit |
| --- | --- |
| `bash` | About 5 minutes |
| MCP tool | About 4 minutes |
| MCP tool whose server keeps streaming its response | About 5 minutes |
| Other tools that `EnvironmentWorker` or the session tool runner runs | 325 seconds, in the latest SDK version |

If you later move that custom tool into either helper, the 325-second limit applies to it.